When you know the ID of one Workspace in your organization and want its details from the Claude API, send a `GET` request whose path ends in that ID:

```
GET /v1/organizations/workspaces/{workspace_id}
```

The route sits under `/v1/organizations/` and addresses exactly one Workspace per request. Its name in the Claude API is Get Workspace.